During a screen share with her team, Dalia, a release manager, sees bursts of light go off behind her Claude Code desktop chat just after Claude reports on a branch. It happens often on release days, and she wants it to stop during meetings.

The show comes from Anthropic's Theme examples plugin, which sets off fireworks over the theme when Claude says "merged". One show runs at a time. These commands control it:

```
/fireworks
/fireworks auto off
/fireworks auto on
```

Typing `/fireworks` sets off a short show by hand. `/fireworks auto off` turns off the show that goes off on "merged", and `/fireworks auto on` turns it on again. Dalia runs `/fireworks auto off` before her meetings. With the automatic show off, `/fireworks` itself still sets one off whenever she types it.